Hana administers the build system for a small publishing-software firm. The developers have asked her to test their coding agent's setup automatically, and she wants a list of what must exist before she schedules the work.

The practice they are asking for is continuous evals for Claude Code: a suite of task prompts with pass-or-fail checks that runs in CI. Claude Academy's AI-native SDLC playbook names two prerequisites and two pieces of infrastructure.

Prerequisites:
- A CLAUDE.md, part of the configuration that steers the agent.
- A feedback loop, which the playbook covers in Stage 4: Test.

Infrastructure:
- CI that can run Claude Code non-interactively.
- An API key with budget for eval runs.

Hana can confirm the first two with the developers, then arrange the CI capability and a funded key herself.